Priya, a developer at a small logistics firm, has been asked to build a bot that posts delivery updates into her company's Zoom chat, and she wants one place to look when something breaks. The Zoom plugin, found in the partner-built folder of Anthropic's knowledge-work-plugins GitHub repository, is a Claude plugin for planning, building and debugging Zoom integrations. Its team-chat skill contains a troubleshooting guide titled "Common Issues and Solutions", which offers quick diagnostics for Zoom Team Chat development. The guide covers authentication, webhooks, the Bot JID (the bot's address in Team Chat), message sending and buttons. For most errors it names a cause and then gives a fix or a checklist. Priya can find it at `partner-built/zoom-plugin/skills/team-chat/troubleshooting/common-issues.md` and look up the error text she sees.